**Question:** Launch checklist item: is there any reason to hold production traffic back after attaching our bucket to the EFS workspace?

**Answer:** Yes, add a gate at that point. On Claude Platform, attaching your bucket to a workspace with Enterprise Frontier Safeguards (EFS) isn't proof that the change is already in force. Before you send real traffic, confirm that the bucket change took effect.

The risk of skipping the check concerns where data lands. Until the change is effective, Sealed Safety Data might be written to Anthropic-managed storage instead of your bucket. Order the checklist so that the confirmation comes first and real customer requests come after it.